All-in fee disclosures for customers, paired with price moves that preserve fees for operators, can be studied in the entertainment example. Fee disclosures authored by the server, paired with regulated fees that are protected in the operator's tooling, can be studied in the telecom example. In both, the disclosures belong to the storefront and the pricing safeguards to the merchant portal, and the data is fictional. The two samples ship with Claude for commerce, the open-source blueprint for commerce agents on Claude.